**"I already gave Claude tools. What else is there?"**

Mei-Ling, a backend engineer, has learned about tools and MCP (Model Context Protocol) and wired a few individual tools into her app. Claude can call them, yet she still writes long prompts explaining the procedure and attaches reference material separately for each job.

Claude Skills address the layer she is filling in by hand. Skills are higher-level than individual tools because a single Skill combines instructions, code and resources in one package. The procedure she keeps retyping goes in as instructions, working helper scripts go in as code, and her reference material goes in as resources.

Claude discovers a Skill from its name and description and loads the rest when it is relevant. Skills do depend on one particular tool: the code execution tool must be enabled for a Skill to work.